`bedrock_entrypoint.py` is the main orchestrator of the archived riv2025-long-horizon-coding-agent-demo, which builds apps from GitHub issues. It clones the repo, reads `PROJECT_NAME`, resolves the build plan path, sets up the environment and spawns `claude_code.py` as a subprocess. It supports two modes: GitHub mode, driven by issues, and legacy mode. `claude_code.py` is the agent session manager. It wraps the Claude Agent SDK, loads `BUILD_PLAN.md`, the system prompts and example tests, and manages the conversation loop, screenshots and git operations.